Microsoft Foundry (hosted on Anthropic) and Claude Models on Google Cloud (Google managed) share one list of eighteen models whose token spending can be adjusted. It includes Claude Haiku 5.5; Claude Sonnet 4.6, 5, 5.5 and 5.6; Claude Opus 4.5, 4.6, 4.7, 4.8, 5, 5.5 and 5.6; Claude Mythos 5, 5.1 and 5.2; and Claude Fable 5, 5.1 and 5.2. Neither platform lists the feature for Managed Agents. The adjustment is made in the Messages API with the effort parameter, `output_config.effort`.